**Q: Where does the Sentry API expose crash-free rate?**

Crash-free rate is part of what Sentry calls release health, and it comes from the organization's sessions endpoint, `GET /api/0/organizations/{org}/sessions/`. The sentry-api skill's reference in Anthropic's claude-tag-plugins repository lists four parameters for it: `field`, `groupBy`, `interval` and `statsPeriod`.

The `field` parameter selects what is measured. Two example values are `sum(session)` and `crash_free_rate(session)`, and the second is the one you want. `statsPeriod` is a relative time window such as `24h` or `14d`.

```
GET /api/0/organizations/acme/sessions/?field=crash_free_rate(session)&statsPeriod=14d
```

Here `acme` stands in for your organization slug.